"Will I have to refresh it after every commit, and could it delete a branch when I'm not looking?" Mei, who leads a small team building a mobile game, asked both questions before letting a Git visualization tool near the team's repository.

For Branchline, a plugin that shows a repository's Git history beside a Claude chat, the Claude marketplace listing answers both in one sentence: "It updates by itself and never changes the repository without asking." The first half means that the view of branches, tags and HEAD stays current with no manual refresh from Mei. The second half matters because Branchline points out which merged branches can go. According to the listing, a change to the repository does not happen unless Branchline has asked first, so the decision stays with her.